Check the model number before upgrading any code that reaches Claude through Amazon Bedrock. At 4.6 or lower, the calls should be left on their present API version: SDK users hold their SDK at its current version, and code that sets the version directly sends the value it already sends. The order for moving forward is model first, version second, meaning a switch to Claude 4.7 or later precedes the upgrade. This limit exists because Bedrock makes Claude API version `2026-10-21` available only from Claude 4.7 onward.